`client.messages.batches.list()` lists Message Batches in the Anthropic Python SDK. A Message Batch is a set of Claude Messages API requests submitted together for asynchronous processing. The call accepts a `limit` argument such as `limit=20`, and a `for` loop over its return value walks through all batches on every page, not just the first page.

```python
for batch in client.messages.batches.list(limit=20):
    print(batch.id, batch.processing_status)
```